Reading the details of a trusted external identity provider through the Anthropic Terraform provider takes one input: the issuer's ID, given as a string. Values such as `id`, `name`, `issuer_url`, `jwks` and `poll_status` come back read-only and cannot be set in the block. That one input to the `anthropic_federation_issuer` data source is named `federation_issuer_id`.

```hcl
data "anthropic_federation_issuer" "idp" {
  federation_issuer_id = var.federation_issuer_id
}

output "issuer_name" {
  value = data.anthropic_federation_issuer.idp.name
}
```